The `<id>`, `<title>` and `<content>` tags are the three fields of a knowledge base article in the XML pattern Anthropic's IT support prompt uses to pass articles to Claude. `<id>` gives the article a number, `<title>` names it, and `<content>` holds its numbered steps. The three fields sit in one `<entry>` per article, and `<kb>` wraps all the entries.

```text
<kb>
  <entry>
    <id>1</id>
    <title>Reset Active Directory password</title>
    <content>1. Go to password.ourcompany.com
2. Enter your username
3. Click "Forgot Password"
4. Follow email instructions</content>
  </entry>
</kb>
```